**`httpx2.HTTPStatusError` from a Linked billing refresh**

`httpx2.HTTPStatusError` is what Anthropic's Python refresh sample for Claude Platform Linked billing (Claude Platform OAuth beta) raises for a refusal that keeps the customer's refresh token. On the first request, those are a `429`, a `503` refusal (top-level `"type": "error"` plus a `retry-after` header), and any `4xx` other than `invalid_grant`. First the sample saves the original record, `tokens`, removing the hold that blocked resending. The caller is responsible for waiting and sending again after a `429` or a `503` refusal.

```python
# reached after lost responses and invalid_grant are handled
if response.status_code != 200:
    # A refusal that keeps the refresh token, so take the hold off.
    save_tokens(connection_id, tokens)  # your secret store write
    response.raise_for_status()
```